**I assumed that once Claude was set up at our nonprofit, adoption would take care of itself, since it's an optional tool. Why keep investing in champions?**

Anthropic's guidance for Claude for nonprofits admins holds that sustainable adoption means building internal expertise. As AI becomes embedded in role expectations rather than remaining optional, your trained champions become the peer support network that scales organizational impact. A rollout first recruits 3–5 champion team members for pilot feedback in the Activation phase. In the final Expansion phase, organizations run internal train the trainer programs to build expertise, with the self-paced Claude train the trainer course as a resource.